The brief for a crossword magazine's clue-editing assistant fits on a sticky note: keep the standard abilities, but no command line, no page fetching and no searching. Anil needs that note as one piece of JSON.

Claude Managed Agents (beta, `managed-agents-2026-04-01`) expresses it as a single entry in the `tools` array of the raw HTTP request to `POST https://api.anthropic.com/v1/agents`:

```json
{
  "type": "agent_toolset_20260401",
  "default_config": { "enabled": true, "permission_policy": { "type": "auto" } },
  "configs": [
    { "name": "bash", "enabled": false },
    { "name": "web_fetch", "enabled": false },
    { "name": "web_search", "enabled": false }
  ]
}
```

The `type` selects the built-in agent toolset, and `default_config` turns its tools on. The three `configs` items then remove `bash`, `web_fetch` and `web_search` by name. The entry also sets the `auto` permission policy, under which a call can pause for approval. If the assistant runs with nobody watching, Anil answers `deny`, and he never answers `allow` to every paused call.